A game studio's story-writing tool drafts scenes on Claude Sonnet 5.5 and polishes them on Claude Opus 5.5. Each stage needs different instructions, so the code rewrites the system prompt at the handoff, and the earlier reasoning is invalidated.

An appended `role: "system"` message fits here. The Claude API's prefix check requires the content before each `thinking` block to be unchanged, and Claude Opus 5.5 checks Claude Sonnet 5.5's blocks. Keep the top-level `system` and `tools` identical for both, then add the new instructions to the end of `messages` with the role `system`. Word them to say that they replace the last model's instructions, such as "These instructions replace the drafting instructions." Use the same route for anything else that must change mid-conversation.

The target model must accept such messages; Claude Sonnet 5 doesn't. Inside a tool loop, Claude Sonnet 5.5 can ignore them.